Omar, a technical writer, installed an add-on so that Claude Code would approve actions while he edits guides in another window. Many prompts went away, but the session still pauses whenever Claude puts a question to him, and one connected tool still waits for his response.

His add-on is a mod that approves calls through the `tool.check` event. In Claude Code v2.1.292 or later, that approval doesn't skip the prompt for a tool that requires user interaction. `AskUserQuestion` is one such tool. Another is any MCP tool, meaning a tool supplied by an MCP server, that is marked `requiresUserInteraction`.

The pauses Omar sees are expected on those versions, and he answers those prompts himself. Adding a hook wouldn't silence the MCP tool either, because MCP tools marked `requiresUserInteraction` still prompt when a hook returns `"allow"`.